Cleanup code for a dynamic workflow run needs a signal that the run's status will not change again. Claude Managed Agents (beta) provides it in `workflow_run.status_ended`, after which no running or idle event comes for that run. The event's `result` tells how things finished: `{"type": "completed"}` when the workflow finished, `{"type": "stopped"}` when the agent stopped the run or the session was archived, and `{"type": "error", "error": {"type": ..., "message": ...}}` when the run couldn't finish. An unknown `type` should be handled as a run that ended some other way.